Spans from the Claude add-ins for Excel, PowerPoint, Word, and Outlook (Claude for M365) arrive at a custom OpenTelemetry collector on the path `/v1/traces`, and log records arrive on `/v1/logs`. An administrator types neither path, because the add-in appends each one to a base address. That address must be a complete URL beginning with `https://`, and it must not already end in `/v1/traces`. The setting that holds it is `otlp_endpoint`. With `https://otel-collector.example.com` as the value, exports go to:

```text
https://otel-collector.example.com/v1/traces
https://otel-collector.example.com/v1/logs
```